Consider a nightly triage deployment in Claude Managed Agents (beta) whose vault has been archived. At the next cron trigger, session creation fails, a failed run with `vault_archived_error` is recorded, and the deployment is paused. An archived environment (`environment_archived_error`) or a vault that cannot be found (`vault_not_found_error`) has the same effect, as do other unrecoverable session-creation errors. The operator repairs the resource or points the deployment at a different one, then unpauses. The run's error type is repeated on the deployment in `paused_reason.error.type`.